**Questions and answers: social platform cookies on anthropic.com and claude.ai**

*Why would claude.ai hold a cookie from Facebook, Reddit or TikTok?*
Anthropic's websites use cookies in three categories, which are necessary, analytics and marketing. Cookies from these three companies are in the marketing category and are used for targeted marketing on both anthropic.com and claude.ai.

*What are they called, and how long do they last?*
Facebook's `_fbc` has the longest life of the five, at 2 years. Reddit's two cookies, `_rdt_uuid` and `_rdt_cid`, last 1 year apiece. Facebook's `_fbp` and TikTok's `_ttclid` both expire after 90 days.

*Where do I control how my data is used while I am in claude.ai?*
Open the overflow menu and choose "Settings > Help > Your privacy choices".

*Is there a route outside claude.ai?*
There are two. The footer of Anthropic's main website, anthropic.com, has "Terms and policies > Privacy choices". Enabling global privacy controls in your browser also controls how and when your personal data is shared or used.

*Can I refuse every cookie this way?*
No. Necessary cookies cannot be refused, because they provide the basic functionality of Anthropic's Services.

*Will these names and lifespans stay the same?*
They may not, as Anthropic may update its cookie tables from time to time. Anthropic's Cookie Policy is the place to read more about how it uses cookies and why.